**Worked Example: Taking a Theme to Market Researcher**

An analyst has an investment theme in mind and wants two things from it: candidate stocks and a valuation comparison of public companies. The Market Researcher plugin, listed in the Claude marketplace on claude.com, accepts this kind of starting point. It takes a sector or theme and turns out an industry overview, a competitive landscape, peer comps and an ideas shortlist. The analyst's two needs match the last two items.

*Finding candidates.* The plugin's idea-generation component handles systematic stock screening and investment idea sourcing. It combines three methods: quantitative screens, thematic research and pattern recognition. The ideas that it surfaces run in both directions, long (positions that gain if a stock rises) and short (positions that gain if it falls). An analyst starting from a theme is therefore not limited to names to buy.

*Comparing valuations.* For the second need, the relevant component is comps-analysis, whose listing names public company valuation as a use. It builds comparable company analyses, known as comps, in Excel/spreadsheet format. These contain operating metrics, valuation multiples and statistical benchmarking, and the listing calls them "institutional-grade."

*Matching needs to components.* The request for candidate stocks corresponds to idea-generation, which surfaces new long and short ideas. The request for a valuation comparison corresponds to comps-analysis, which delivers its work as a spreadsheet.